Returning from a month away, a nonprofit coordinator can't remember who may message his Telegram bot, which chats it is active in, or whether anyone is still waiting for approval.

In the Telegram plugin for Claude Code, running the access skill with no arguments prints the current state: the policy, the allowlist, pending pairings and enabled groups.

```
/telegram:access
```

To adjust behavior afterwards, he uses `/telegram:access set <key> <value>`. It sets five config keys: `ackReaction` (the emoji reaction on receipt), `replyToMode` (threading of split replies), `textChunkLimit` (the split threshold), `chunkMode` (the split strategy) and `mentionPatterns` (regexes that count as a mention in groups). For example:

```
/telegram:access set ackReaction 👀
```